**Where an organization owner checks balance, caps and seats**

An organization owner in Claude for government may want to know how many seats the organization has been allocated, whether a spend cap applies to it, and what balance its spending comes out of. All three questions belong to one place in the organization admin portal, the Billing page. Not every organization sees a balance figure there, and when none is shown the page gives the reason.